Rolling back a temporary spend cap increase requires knowing what the cap was beforehand, so read and save it first. In a Claude Enterprise organization, the Spend Limits API reports this as the member's effective limit: `amount` holds the cap (null for unlimited), `period_to_date_spend` holds the spend so far, and `scope.user_id` identifies the member when the scope type is `"user"`. The Python SDK method that fetches it, filtered here to one user and the monthly period, is `effective.list`:

```python
client = anthropic.Anthropic()

rows = client.beta.organization.spend_limits.effective.list(
    user_ids=["user_01AbCdEfGh"], period=["monthly"]
)

for row in rows:
    if row.scope.type == "user":
        print(row.scope.user_id, row.period_to_date_spend, row.amount or "unlimited")
```